# Enterprise Frontier Safeguards Setup Compared Across Platforms

Enterprise Frontier Safeguards (EFS), in beta, takes one application in Anthropic's Verification Portal on Claude Platform, Claude Platform on AWS, and Claude Models on Google Cloud (Anthropic managed). One rule holds on all three: approval brings eligibility only, and EFS turns on after the company accepts the terms and sets up a workspace. The platforms differ in how an organization gets classed as internal use or customer use.

That class affects the data retention exemption. The exemption lets an organization that already has Legacy zero data retention (Legacy ZDR) use supported Covered Models, the models that require data retention, under Legacy ZDR. It doesn't turn Legacy ZDR on.

| Question | Claude Platform | Claude Platform on AWS, Claude Models on Google Cloud (Anthropic managed) |
| --- | --- | --- |
| Does the portal ask how an organization is used? | Yes, in the setup prompts | No |
| Who sets internal use or customer use? | The company, in the portal | The Anthropic account team or support, on request |
| When does an eligible organization get the exemption? | When marked **Internal use**, with or without accepting the EFS terms | Once it is set to internal use |

On Claude Platform, setup begins at portal.anthropic.com. The company opens **Enterprise Frontier Safeguards** under **Programs** and clicks whichever setup button appears, such as **Finish setup**. Besides organization use, the prompts ask whether each organization processes PHI (protected health information).

On the other two platforms, the company starts by asking its account team or support to set the organization's use.